**Q: Vidcast through Claude: only my own videos, right?**

No, it reaches beyond your own. With the Webex Suite MCP, listed in the Claude marketplace as Webex for Claude, you can browse your own Vidcast videos, find videos that others have shared with you, and search across org-wide Vidcasts. You can also ask for a transcript or highlights from any video, which the listing presents as a way to get the key moments. Its example requests include asking Claude to show videos shared with you this week, to get the highlights from yesterday's all-hands video, and to find Vidcast videos about new product onboarding.